Is a two-case gain real? The maker of a Claude-powered spreadsheet-formula helper asks this after several rounds of small ups and downs. He has two runs of exactly the same code on file, and between them three cases switched from pass to fail or back.

That comparison is the noise-floor check in the `/claude-api hillclimb` workflow, which tunes an app in rounds against a fixed eval. Count the pass/fail flips between identical-code runs and set them beside the round-over-round score delta. When the flips are as large as the delta, the movement is variance, and the loop is at the noise floor on that lever. Three flips against a two-case gain meets that condition. Instead of another content edit, the options are to report the best version so far, raise the number of reps (repeated runs per case), or change the target.